**Windows user here. Is Claude Code's cross-session messaging Mac and Linux only? What version do I need?**

Windows is supported. Cross-session messaging, which lets Claude pass a text message from one of your Claude Code sessions to another, is available on macOS, Windows and Linux, and Linux running inside WSL 2 counts. The minimum version depends on how you run it. Native Windows needs Claude Code v2.1.234 or later. On macOS, Linux and WSL 2, v2.1.224 or later is required. Run `claude --version` to see yours. The provider can raise the bar: on Amazon Bedrock, Claude Platform on AWS, Google Cloud's Agent Platform or Microsoft Foundry, or with feature-flag fetching off, same-machine messaging needs v2.1.248 or later.